**Q: I'm about to hand Claude Tag a sensitive task in our private channel for the first time, and I'd like to know what it can actually reach. Is there a quick way to check?**

Ask Claude directly in that private channel before you start:

```
@Claude what can you access from this channel?
```

If Claude is not yet a member, add it first with `/invite @Claude`. After checking its access, run the task. You are done when Claude's reply is visible only in that channel and uses only what that channel holds. The check is worth making because whatever Claude's account can read in a tool connected to the channel is available to every member through Claude.